**Devices that left the admin console on an older release**

*Our machines left the Enterprise Admin Console back on a Claude Desktop release before 2.37337.0. They can't be pulled back to the console when we update, right?*

They can. On Claude Desktop 2.37337.0 or later, a device whose managed profile has no key restricting the deployment mode returns to the admin console's configuration at its next launch, without asking the user. That includes a device that left the console's configuration on an earlier release. Add `disableDeploymentModeChooser` to the profile before devices update. If some devices have already updated, you can still add the key: a key added later takes effect at the device's next launch.